Complex operations on Railway that take several steps have a dedicated route in Claude's Railway connector. Railway has its own infrastructure agent, able to inspect services, diagnose failures, and apply configuration changes on behalf of the user. The connector, available in the Claude marketplace, links Claude to that agent through a conversational bridge. The tool that provides the bridge is named railway-agent.